The droplinked plugin's entry in the Claude marketplace summarizes it with the phrase "Read-only agentic-commerce discovery." Read-only means that the plugin retrieves information rather than changing it, and discovery names its role of finding things. What it discovers, according to the same entry, are products across droplinked's KYB-attested merchant network, which users can also verify through the plugin.